A solo lawyer returns from two weeks away and cannot remember which client files are open or which one she was last working in. She uses the corporate-legal plugin from Anthropic's claude-for-legal repository, where each client engagement has its own folder, called a matter workspace. One command gives her the overview:

```
/corporate-legal:matter-workspace list
```

The skill tells Claude to enumerate `matters/*/matter.md` and read each file's front-matter or first few lines to extract the status. Claude then prints a table with six columns: Slug, Client, Matter type, Status, Opened and Active. A slug is the matter's short name, in lowercase with hyphens. The currently active matter carries a `*`, which shows her where she left off. If any closed matters exist in `_archived/*`, they appear under a separate "Archived" heading.